While reading a diagnostic report from an analyst's laptop, a help desk agent noticed a warning that the organization behind the analyst's sign-in was missing from a list. The agent wondered whether it needed any action.

It did. In third-party (3P) deployments, Claude Desktop v4.16336.0 (2026-11-03) added this warning to the app's log and diagnostic report. It appears when someone is signed in with Claude Console and that Console organization is not in the `forceLoginOrgUUID` list of the device profile.

The release notes of 2026-11-03 said that a coming release would allow only listed organizations. The agent should therefore pass the finding to whoever manages the device profile, who adds the Console organization's ID to `forceLoginOrgUUID` so that the analyst's sign-in is allowed once the list is enforced.